**Rows as a JSON array, or as a string?**

*Python user:* My query returns a list of dicts. Can I put that list directly in the result for Claude's script, or does it need serializing?

*Answer:* Serialize it. For programmatic tool calling on the Claude API (code execution tool `code_execution_20260120` or later), structured data goes back as a JSON-encoded string inside a `tool_result`, in a `user` message:

```json
{
  "role": "user",
  "content": [
    {
      "type": "tool_result",
      "tool_use_id": "toolu_abc123",
      "content": "[{\"customer_id\": \"C1\", \"revenue\": 45000, \"orders\": 23}, ...]"
    }
  ]
}
```

Note the escaped quotes: `content` is one string (the `...` stands for further rows). The result is passed to the running code, which can parse it with `json.loads`. Only a string or `text` blocks are accepted here.